An approval tool at a ferry company loads Claude's GitHub access into a form, waits days for a manager's sign-off, then submits the edited form. Teams complain that repositories they granted in the meantime keep vanishing.

The cause is how the Claude Tag API, a beta for Claude Enterprise organizations only, updates a Claude Tag Bundle. A Bundle gives Claude repository access wherever it is attached in Slack. An update removes every repository missing from a list that it sends, including one added in claude.ai after the tool read that list.

The fix is to build the update from a new read at submission time, here in the Python SDK:

```python
import anthropic

client = anthropic.Anthropic()
bundle_id = "capp_011CZkZjLP1cWxj5EtMmdgbq"

current = client.beta.organization.claude_tag.bundles.repositories.retrieve(bundle_id)
client.beta.organization.claude_tag.bundles.repositories.update(
    bundle_id,
    repositories=[*current.repositories, "acme/web"],
)
```

An addition made in claude.ai between these two calls would still be removed.